**Spelling and declaring `type_`**

`type_`, with a trailing underscore, is how a TypeScript driver names the `type` member of Claude's browser toolset (beta). A member is a browser action that your subclass of `BetaAbstractBrowserToolset20260801` implements. Declare `type_`, like every other member, as a method. The TypeScript SDK finds members on the prototype, so an arrow-function field is the wrong form.

```typescript
// Method: use this form
type_(ctx, input) { /* ... */ }

// Arrow-function field: don't use this form
type_ = (ctx, input) => { /* ... */ };
```